**Decision guide: matching MCP tunnel log lines to the failing layer**

MCP tunnels on Claude Platform (research preview) involve two components that write useful logs. One is cloudflared, which connects outbound to the tunnel edge. The other is the proxy, which handles inner TLS from Anthropic and dials your upstream MCP servers. What you observe tells you which layer to work on.

**No connection at all.** Work on the outbound layer. Verify that no firewall stops TCP/UDP traffic leaving on port 7844 for the tunnel edge, and examine `TUNNEL_TOKEN`, which fails when it is missing, expired or copied with a mistake.

**cloudflared warns about UDP receive buffer sizes.** Nothing has failed on account of this line. It is QUIC tuning advice, so look elsewhere for the cause of any outage.

**The proxy logs `tls handshake failed`.** Work on certificates, because Anthropic refused the proxy's certificate during inner TLS. Ask three questions. Is the signing CA registered with Anthropic for this tunnel? Does the Subject Alternative Name match `*.<tunnel-domain>`? Is the server certificate still unexpired?

**The proxy reports an IP validation failure on Kubernetes.** Work on the upstream layer. Some managed Kubernetes distributions place the Service CIDR outside the RFC1918 private ranges that the proxy accepts by default. Run this check:

```bash
kubectl get svc kubernetes -n default -o jsonpath='{.spec.clusterIP}'
```

A result outside the private ranges means you should find your cluster's Service CIDR and add it to `upstream.allowed_ips`, along with the private ranges your other upstreams use.